A sneaker-resale marketplace has a listing assistant whose AWS key fails Claude Platform's check. The cloud administrator points to an IAM change made last week and says Anthropic's access is already handled.

For customer-managed encryption keys (CMEK) on AWS KMS, access granted through IAM instead of the key policy is itself a cause of failed verification. Anthropic's role needs its access written in the key policy. The developer prints the policy to see what is there:

```bash
aws kms get-key-policy \
  --region <REGION> \
  --key-id <KEY_ARN> \
  --policy-name default
```

While the policy is open, she checks a second thing. A `compartment_uuid` condition, which names workspaces by their compartment IDs, must list the compartment ID of each workspace the key is attached to. A workspace missing from that list also fails verification.